Existing Model Context Protocol (MCP) clients and servers that call `roots/list`, `sampling/createMessage` or `logging/setLevel` were not expected to break when those features became deprecated. While the deprecation period lasted, behavior on the wire stayed the same and Roots, Sampling and Logging functioned exactly as before. This finding of no backward compatibility issues, limited to the time before removal, came from SEP-2577, created on 2026-04-14.